Polling the Compliance API means the organization calls Anthropic to retrieve records after the fact. The direction can be reversed: Anthropic posts each governed conversation's transcript to the organization's own server, which stores it on arrival and answers `allow` every time, so its verdicts never block a request. Claude Enterprise organizations build this push-based archive with Inference hooks, using the AI security server as the archiver.